**Q: If I ask Claude Haiku 4.5 about something from May 2025, can I trust it to know?**

Be cautious, because May 2025 sits between the model's two cutoff dates. Claude Haiku 4.5 has a reliable knowledge cutoff of Feb 2025, which marks the date through which its knowledge is most extensive and reliable. Its training data cutoff comes later, in Jul 2025. A May 2025 event is therefore before the end of the training data but after the period that Claude Haiku 4.5 knows best. When you judge what the model can be depended on to know, Feb 2025 is the date to use.